**I locked down `allowedEgressHosts` and pinned a proxy in Claude Desktop on 3P, so nothing from the sandbox VM should go out directly. Correct?**

Not quite. The sandbox virtual machine makes its own update checks, and those connect directly with no proxy. The proxy you pin through `egressProxyUrl` or `egressProxyPacUrl` doesn't carry them, and neither do the OS proxy settings. `allowedEgressHosts` doesn't limit them either. That key applies to the commands that the agent runs in the sandboxed shell, where it sits in front of any proxy, but the virtual machine's update checks fall outside it. Direct connections for those checks are expected behavior, even on a device with both settings in place.